Before sending invoices to Claude for extraction, an accounting-software developer named Amara counts the tokens of each request, including a hand-written JSON schema kept as a Python dict. After upgrading the Anthropic Python SDK from 0.x to v1, the count raises a `TypeError`, yet a colleague's similar call that passes a class still works.

In v1 the `output_format=` argument of `messages.parse()`, `messages.stream()`, `messages.count_tokens()`, `beta.messages.parse()`, `beta.messages.stream()` and `beta.messages.tool_runner()` accepts only a type. The raw schema dict that `messages.stream()`, `messages.count_tokens()` and `beta.messages.stream()` accepted in 0.x now raises that error and must be passed through `output_config`:

```python
# schema dict
client.messages.count_tokens(..., output_config={"format": {"type": "json_schema", "schema": {...}}})
# class, unchanged
client.messages.count_tokens(..., output_format=Order)
```

Amara moves her dict into `output_config` and keeps `output_format=` for classes.